"Nobody sent anything, so why did the agent start responding again?" asks an engineer running a market-research product. Her logging assumed that only her backend could send the agent a message.

Her session uses async tools in Claude Managed Agents, which is in beta. With async tools, the agent waits after a response that only starts scripts or uses no tool, and an arriving message is one of the things that ends that wait. The message can come from the developer or from inside the session. Three kinds come from inside: a subagent's reply, a follow-up from the primary thread, and the notice that a workflow run ended.

If her agent handed competitor analysis to a subagent, that subagent's reply is enough to end the wait. Her monitoring should treat all three inside messages as ordinary reasons for new activity.